**Q: New admin here. I set `orgPluginSettings` in our Claude apps gateway policy, but a few users' Claude Desktop installs act as if there's no plugin tool policy at all. What should I check?**

Check which Claude Desktop version those users have. The Claude apps gateway serves `orgPluginSettings`, set in a managed policy's `desktop` block in `gateway.yaml`, in array form. Claude Desktop releases before 1.15200.0 ignore that array form and enforce no plugin tool policy, which matches what you describe.

Update Claude Desktop on members' machines to 1.15200.0 or later before you rely on the setting. Until a given machine is updated, treat the plugin tool policy as unenforced there.